Digital businesses that want experience analytics available inside Claude can find it in the Claude marketplace on claude.com. The entry there is Contentsquare, a plugin that carries the one-line description "Experience analytics platform for digital businesses" and can be added to Claude from its marketplace page with the "Add to Claude" button.